Revoking Anthropic's access isn't part of the cleanup after an Enterprise Frontier Safeguards (EFS) customer's user profile is deleted on Claude Platform. A customer who wants to withdraw that access waits until the platform has spoken with its Anthropic account team. In the meantime three things stay in place on the customer's side: the bucket, any key, and the access that Anthropic has to the bucket and the key.